**Q: What goes into a DOE row in the litigation-legal `/claim-chart` skill, and what if we don't have the prosecution history yet?**

A: A doctrine of equivalents (DOE) candidacy row in this skill from Anthropic's litigation-legal plugin holds a one-paragraph function-way-result sketch, per-element flags for prosecution history estoppel and dedication-to-the-public risk, and citations to the evidence that would support the equivalent. Its columns are:

```markdown
| [#-DOE] | Element | Accused feature | Function-way-result | PH estoppel? | Dedication risk? | State |
```

If the rows can't be produced, for example because no prosecution history is available or no accused-product evidence grounds the function-way-result analysis, Claude is told to say so explicitly and route the item to `needs-evidence`. Skipping DOE silently is not permitted.